# True or false: five beliefs about Claude on Amazon Bedrock

Each statement concerns the `bedrock-runtime` endpoint and its two APIs, InvokeModel and Converse. Decide before reading the answer.

**1. "Sending a PDF to Claude means using InvokeModel."**
False. PDF support works with either API, so a Converse application can keep using Converse for documents.

**2. "A request that fits within the token limit is small enough to send."**
False. Bedrock caps request payloads at 20 MB. With large documents or numerous images, the size cap might stop the request before the token limit does.

**3. "A model that supports the browser use toolset also supports the computer use toolset."**
True. The two toolsets work on the same models. That set is a selection of models rather than all of them, and the toolsets are available through the InvokeModel API. To turn one on, place an entry in the `tools` array whose type is `browser_toolset_20260801` for browser use or `computer_toolset_20260801` for computer use.

**4. "A regional endpoint always costs the same as a global one."**
False. Regional endpoints (CRIS) keep traffic routed through specific geographic regions, and data residency and compliance requirements call for them. For Claude 4.5 and later models they are priced 10 percent above global endpoints, which route dynamically. That premium applies outside AWS GovCloud.

**5. "The geography of a regional endpoint is visible in the model ID."**
True. The prefix names it, as `au` does for Australia and `jp` does for Japan, while `global` marks the global endpoint. A given model may not offer both endpoint types.